**URL files and MCP tool lists in the prefix check**

A file sent by URL and an MCP tool list are special cases for the prefix check, which Claude models with preserved thinking, such as Claude Opus 5.6, run on the content before resent thinking blocks. Ordinarily the check compares what the developer sent. For a file given by URL, the API compares what it fetched instead. The same holds for an MCP tool list on the Claude API, and code using the MCP connector must pin each server's tool list.